The past 180 days of audit logs are available for export from a Claude Enterprise organization, and the time to export them is before closing it. Either the Primary Owner or an Owner can do this. Where customer-managed encryption keys are in use, the Compliance API is the route instead. The step matters during a migration because audit logs aren't carried into Claude Desktop on a third-party provider, also known as Claude Desktop on 3P.